All of your customers' traffic in Linked billing (beta, Claude API) is sent by one identity, your operator service account, so each request has to say which customer it serves. You do that by giving the customer's user profile ID, such as `uprof_01HV9Z`, in the `anthropic-user-profile-id` header. Usage is counted on that profile whether the customer pays or you do. The SDK writes the header for you from its user profile parameter, which Python names `user_profile_id`.